**Is GitLab's AI code review meant to catch problems before we release, rather than after?**

Before release, yes. GitLab's listing on the Claude Marketplace, where GitLab is a "Powered by Claude" product, says that AI support on merge requests and code review "helps teams catch issues earlier, before release." A merge request is a proposed change that teammates review before it joins the main code, so the support applies while a change is still under review. The listing puts this under the heading "Review changes with more context." It describes the AI as helping teams catch issues, and the benefit is GitLab's claim.